**Q: All these different citation tags clutter the draft. Surely the privacy-legal dsar-response skill lets Claude swap them for one generic "verify" label?**

It doesn't. The dsar-response skill in anthropics/claude-for-legal says the tags are never to be stripped or collapsed. Citations retrieved by a tool keep the tag showing where they came from: `[Westlaw]`, `[issuing authority site]` or the MCP tool name. Web-search citations remain `[web search — verify]`, and citations the user supplied remain `[user provided]`. Model-knowledge citations get one of three tiers: `[settled]`, `[verify]` or `[verify-pinpoint]`.

The skill's reason for tiering instead of a single blanket "verify" tag is that it surfaces the real verification work. In its words, "a reader who verifies everything verifies nothing."